**Decision guide: what a re-run of setup does in the road trip planner quickstart**

The road trip planner quickstart for Claude Managed Agents (anthropics/claude-quickstarts) is set up by `./agents/setup.sh`, which runs `ant apply` and then adds vault credentials. Whether running it again helps depends on the situation.

**Setup failed partway.** Run it again. `ant apply` enters every resource in the lockfile `claude-lock.json` as soon as it is created, so the second run continues where the first broke off.

**You edited the vault, environment or an agent file after a full run.** Run it again, and the edits are applied from those files.

**You changed an agent.** The update becomes a new agent version, and new trips pick it up. When the edited agent is the reviewer, the planner's roster is re-pinned as well.

**You made the flip in README step 2, the vault demo.** A re-run leaves it in place. Setup creates two `environment_variable` credentials once, hardcoding the `injection_location` (where in the request the key goes) that each vendor documents: header for the National Park Service, body for Windy. After creation the script does not touch them again.

**You have IDs from an older copy of the app in your env files.** The lockfile already takes precedence. Through `src/lib/resources.ts`, the app takes the planner, environment and vault IDs from `claude-lock.json`, which `ant apply` writes beside `package.json`. `CLAUDE_AGENT_ID` and similar variables in `.env`, `.env.local` or the shell apply only where the lockfile has no entry, so stale values cannot aim the app at archived resources. The quickstart's walkthrough still recommends deleting them to avoid confusion.